A retailer that plans with spreadsheets and tribal knowledge sits at the bottom of a six-point AI readiness scale, at 1 or 2, while one that has AI-augmented demand forecasting and automated replenishment sits at the top, at 5 or 6. Between them, at 3 or 4, is the retailer with centralized planning tools and historical analytics. These descriptions define the merchandising and planning systems row of the readiness matrix in Anthropic's Enterprise AI Transformation Guide for Retail.